**Found a `~/.claude/remote/` directory on our Linux dev box with four subfolders. What's each one for?**

Claude Desktop creates that directory for SSH sessions, which run Claude Code on a remote machine. On Linux or macOS it sits in the home directory of the user that Desktop logs in as.

| Folder | What it holds |
| - | - |
| `~/.claude/remote/srv/` | Desktop's helper program, `server`, with one folder for each version |
| `~/.claude/remote/ccd-cli/` | Claude Code itself, with one file for each version |
| `~/.claude/remote/run/` | The helper's socket, its log, and the token that Desktop presents to the helper |
| `~/.claude/remote/plugins/` | Plugins, skills, and MCP server values copied by Desktop |